Getting an SMTP password into Kubernetes without recording it in shell history or overwriting other keys takes two steps for self-hosted Claude Managed Agents. Read the password into a variable with `IFS= read -rs SMTP_PASSWORD`, run by itself. Then base64-encode it and merge it into the Secret:

```bash
[ -n "$SMTP_PASSWORD" ] && printf '{"data":{"CMA_MAIL__PASSWORD":"%s"}}' "$(printf %s "$SMTP_PASSWORD" | base64 | tr -d '\n')" \
 | kubectl -n cma-server patch secret cma-server-keys --type merge --patch-file /dev/stdin
unset SMTP_PASSWORD
```

Output of `patched` means it worked. The target is `cma-server-keys`, unless `server.secretName` gives another name or `earlierNames: true` in the values file changes the names.